Restaurant menus reach a Claude wine-pairing assistant in two forms: saved web pages and printable documents. To show them to reviewers, the developer has been screenshotting each menu in several pieces.

A hillclimb eval report can display the originals. In the hillclimb state schema (v2) for `state.json`, an attachment of kind `html` appears in `report.html` inside a sandboxed, scrollable iframe. An attachment of kind `pdf` appears in a scrollable embed that uses the browser's native viewer. Listing the menus as input artifacts on the test case places them above the first user turn of the transcript:

```json
"attachments": [
  { "kind": "html", "ref": "menus/bistro.html" },
  { "kind": "pdf",  "ref": "menus/tasting.pdf" }
]
```

Size sets one limit: a path under 2 MB is inlined when the report is built, while a larger file shows as a download chip.